Whether to resend a Compliance API project or file delete that did not run depends on the individual response. For projects in the new projects experience, some `deletion_not_run` 503s are worth repeating with exponential backoff, possibly for some time, while others would produce an identical result on every try. Content that still needs removal can be raised with an Anthropic representative, along with the `request-id` header. The client learns which kind of 503 it received from `x-should-retry`: `true` permits a retry and `false` rules it out.